A chat bot at a sportswear brand on Claude Enterprise posts each person's monthly Claude cost. Its formatter reads `row.actor.user_id` and `row.amount` from the legacy `client.beta.organization.analytics.user_cost_report.list(...)`, and it must now accept rows from the newer cost call.

Rows in the Usage and Cost Analytics API (beta) are nested. Each has its own `starting_at` and `ending_at`, dimensions under `group`, and metrics under `usage` or `cost`. The actor (the identity behind the requests) is a dimension and the amount is a cost metric, so the Python code becomes:

```python
rows = client.beta.organization.analytics.cost.list(
    starting_at="2026-09-01T00:00:00Z",
    ending_at="2026-10-01T00:00:00Z",
    actor_types=["user_actor"],
    group_by=["actor"],
    limit=100,
)

for row in rows:
    actor = row.group.actor
    if actor is not None and actor.type == "user_actor":
        print(f"{actor.user_id}: {row.cost.amount}")
```

The check confirms that an actor is present and is a user before `user_id` is read.